The `paused` status of an agent on a self-hosted Claude Managed Agents server doesn't guarantee that every sandbox has ended. A sandbox can outlast it in three cases. Its session is terminated, archived or deleted. Its worker lost contact with the server. Someone force-stopped its work item, an action that code inside the sandbox is able to take.